**Worked example: how one outbound email takes shape in Apollo**

Apollo's sales engagement platform uses Claude in four components, described in Anthropic's Apollo customer story. Suppose a salesperson wants to write to a prospect she has never contacted. The four components contribute as follows.

*The template.* She picks a cold outreach template, one of Apollo's pre-built sales templates. All of these templates, re-engagement sequences included, use Claude for dynamic content generation, and the aim is a message that feels personalized rather than templated.

*The signals.* External tools pull outside information about the prospect, such as recent news, company events and hiring patterns. Claude merges it with data from Apollo's database. Apollo calls this signal aggregation, and it lets the email mention something current about the prospect.

*The voice.* With voice and tone matching, Claude analyzes samples of the salesperson's past successful emails, learns her writing style, and adapts the generated content to her voice and preferred tone.

*The draft.* She clicks to create the message. As the story describes it, Claude 3.5 Haiku served as Apollo's AI Copywriter model and generated all AI-driven outbound messages, from personalized emails to follow-up sequences. The copy is tailored to the prospect's industry, role and interests. An AI-written follow-up sequence to the same prospect would come from the same model.

Tyler Phillips, AI Product Lead at Apollo, summarized the flow in his own words: "We use external tools to pull signals and our internal data, then Claude aggregates them to generate messages in your tone and voice, relevant to the target persona." He described Claude as Apollo's "intelligent aggregation model."